"Worth knowing before you send" is the risk section of the review defined by the output template of the proposal-builder skill, in Anthropic's Small Business plugin. Like everything above the attached proposal files, it is for the business owner alone, and it never appears in the customer document. The template tells Claude to keep it honest and separate, reasoning that softening it to be encouraging removes the only reason it exists.